**Q: I've shipped a few agents, and getting most of the way there usually felt fine. Why does Rocket Money's Chase Adams disagree with the usual approach?**

Adams, Rocket Money's VP of AI Engineering, told Anthropic he holds a counterintuitive belief: by the time agents are "good enough to be good enough," they won't need most of what is being done now. Across the industry, he said, people call it great when an agent gets 70% of the way there. For a focused product where people care about it being right, keeping the agent from going off the rails involves a lot more complexity, and a generic harness hides that complexity. He gave this as the reason Rocket Money built Rowan, its Claude-based financial assistant, the way it did.